The script named in `ant beta:worker poll --on-work` gets the claimed work item as JSON on standard input. This applies to the `ant` CLI worker for self-hosted Claude Managed Agents (beta). The poller also supplies four environment variables: `ANTHROPIC_SESSION_ID`, `ANTHROPIC_WORK_ID`, `ANTHROPIC_ENVIRONMENT_ID` and `ANTHROPIC_ENVIRONMENT_KEY`. It does not set `ANTHROPIC_WORK_SECRET`.

```bash
#!/bin/bash
work_item=$(cat)   # JSON from standard input
echo "session $ANTHROPIC_SESSION_ID, work item $ANTHROPIC_WORK_ID"
```